A platform engineer at an online grocery is writing a readiness checklist. Inventory agents on the company's self-hosted Claude Managed Agents servers should obtain their own OAuth tokens for a stock MCP server, and he wants to know what must exist before he edits any settings.

The feature is workload authorization grants (beta), in which the server signs a short-lived JWT for an agent and trades it for an access token. His checklist needs these items:

- The latest release on every server.
- An issuer and signing key that no other deployment uses. If the grocery has a second deployment, the two can't share them.
- An authorization server that fits, or the open-source server Keycloak with extra setup.
- An API client that points at his server, which he uses during setup to list agents.

The MCP server must also use streamable HTTP at an `https` URL with no query or `%`.